**Q: Manual triggering of Claude Code Action is already documented as supported alongside the PR and issue events, correct?**

Not quite. The custom automations documentation for Claude Code Action lists `workflow_dispatch`, the event for manual workflow triggers, as "coming soon". The other GitHub events on its list carry no such note. They are `pull_request` or `pull_request_target` for PRs being opened or synchronized, `issue_comment` for comments created on issues or PRs, `pull_request_comment` for comments on PR diffs, and `issues` for issues being opened or assigned. Reviews are covered by `pull_request_review`, when a PR review is submitted, and `pull_request_review_comment`, when comments are made on PR reviews. The list also includes `repository_dispatch`, which handles custom events triggered via API.